Cache reads on Claude Opus 5.6 are priced at 0.05x the $4 per million base input rate, a multiplier that doesn't hold for every model. Take a 1-hour Claude Managed Agents session with 50,000 input and 15,000 output tokens, where 40,000 input tokens are cache reads. Uncached input costs $0.04, cache reads cost 40,000 × $4 × 0.05 / 1,000,000 = $0.008, output costs $0.30 and runtime costs $0.08. The total is $0.428 USD, down from $0.58 USD without caching.